**Changing one computer use action without touching the rest**

Suppose your executor implements every desktop action except a middle mouse click. Claude's computer use toolset lets you withhold that single member tool and leave the other 16 as they ship: enabled, `zoom` among them, with `defer_loading` (the tool search setting) at `false`. You write an object keyed by the member's name, set `enabled` to `false`, and omit the members you don't want to change. That object is the `configs` parameter of the `computer_toolset_20260801` entry.

```json
{
  "type": "computer_toolset_20260801",
  "configs": {
    "middle_click": { "enabled": false }
  }
}
```